Batch yields at a craft brewery arrive as messy spreadsheets, and the developer of its planning app lets Claude write and run scripts to crunch them without hosting a sandbox himself. The owner asks how long those numbers stay behind after a run.

The feature in use is the code execution tool (`code_execution` on `/v1/messages`), and its container data is retained for up to 30 days. Code execution runs in persistent containers, which makes it stateful. For that reason it is marked "No" for zero data retention, under both Legacy ZDR and the beta Enterprise Frontier Safeguards (EFS) ZDR, and it is also marked "No" for HIPAA readiness.

The developer can give the owner the 30-day upper limit. If he would rather keep execution on his own machines, the client-side `bash` tool runs in his environment and is eligible for both ZDR and HIPAA readiness.